Digital Voice Agent and Live Agent Assistance are two functions of mAI Pilot, the customer experience platform from Humach that is powered by Claude in Amazon Bedrock. As the Claude case study on Humach describes them, Digital Voice Agent enables natural language interactions with customers through voice channels. Live Agent Assistance supports human agents, summarizing information and providing relevant knowledge while a customer interaction is under way.